Noor has a tool's output in hand and tries passing the object straight to Claude. The shapes differ, and the flag that marks a failure is spelled one way by the server and another way by the API.

Model Context Protocol (MCP) and the Messages API use different content blocks, so the result has to be repackaged. When `callTool` returns, the TypeScript client in the MCP tutorial "Build an MCP client" (docs version 2026-07-28) builds this block:

```typescript
toolResults.push({
  type: "tool_result",
  tool_use_id: toolUse.id,
  content: toolResultContent(result),
  is_error: result.isError === true,
});
```

`tool_use_id` ties the result to the `tool_use` block in which Claude requested the tool. `toolResultContent` is the tutorial's helper function that converts MCP content into Anthropic text and image blocks. The last field maps MCP's `isError` to the Messages API's `is_error`, and it is `false` when `isError` is absent.